# Code review: a counter button in a Claude Code mod

The submitted JavaScript draws a counter in a pane opened with the `id` held in `PANE`. It belongs to a Claude Code mod, a plugin whose `ui.render` hook returns what Claude Code draws. `count` is a module-level variable.

```javascript
on('ui.render', { component: 'Pane' }, async ($, e, next) => {
  const { Box, Text, Button } = $.ui.resolve(e)
  return Box({ flexDirection: 'row', columnGap: 2, children: [
    Button({ key: 'more', label: 'Add one', hotkey: 'a', onPress: async () => { count += 1 } }),
    Text({ children: ['Count: ' + count] }),
  ] })
})
```

**What is fine.** The `Button` props are used correctly: `key`, `label`, `hotkey` and an `onPress` callback that runs on a press. `plain` and `dimColor` are also available but aren't needed here.

**Issue 1: no ownership check.** This hook runs for each pane Claude Code draws. Start it with `if (e.requestId !== PANE) return next(e)` so other mods keep their panes.

**Issue 2: no redraw request.** Interactive drawing in a mod always follows one cycle. A callback changes state and calls `$.ui.invalidate('ui.render')`, Claude Code reruns the hook, and the hook builds a fresh tree from the new values. This callback skips the invalidate call.

**Issue 3: the count isn't saved.** For the value to outlast a restart, write it to `$.store`, the key-value store that persists between sessions on your machine.

The revised callback:

```javascript
onPress: async () => {
  count += 1
  $.ui.invalidate('ui.render')
  await $.store.set('count', count)
},
```

Pair it with a read in the `session.start` hook:

```javascript
const saved = await $.store.get('count')
if (typeof saved === 'number') count = saved
```